**Rates that make up list cost**

List cost is the running total that a Claude Managed Agents (beta) session budget is compared against, and three rates feed it:

- Model tokens: the list price of the model that served them.
- Web searches: $10 USD per 1,000 searches.
- Session running time: $0.08 USD per hour.

An estimate built from tokens alone therefore understates how quickly the budget is used by a session that searches the web or runs for a long time.